**Preventing a beta tracing detour around Claude Code's managed destination**

A developer with detailed beta tracing active has Claude Code's logs and traces sent to a separate address instead of through the usual exporters. From v2.1.251, Claude Code discards that developer-chosen address whenever managed settings control the destination of logs or traces, for example through `OTEL_EXPORTER_OTLP_ENDPOINT`, `OTEL_EXPORTER_OTLP_LOGS_ENDPOINT`, a generic or logs/traces credential, or an `otelHeadersHelper`. Managing only metrics, as with `OTEL_EXPORTER_OTLP_METRICS_ENDPOINT`, isn't enough to trigger it. The variable that gets removed is `BETA_TRACING_ENDPOINT`. None of this describes sessions whose collector is chosen in the Enterprise Admin Console.